**Worked example: a QuickDesign plan summary**

Before any paid generation, the QuickDesign plugin's skill has Claude resolve the uploads, prompt and model selection and then emit a plan. Its sample for a UGC (user-generated-content style) video follows. R2V means reference-to-video and "cr" means credits.

```
PLAN SUMMARY
============
Type:        Multi-segment UGC video (3 segments + voice continuity)
Model:       Seedance 2.0 R2V + nano-banana-2 (per-segment edits)
References:  ~/path/to/source.png (1 source image)
Style:       Single-ref talking-head (Style A)
Script:      47 words → 24s total → 2 segments

Seg 1: 24 words / 12s — wide opener
Seg 2: 23 words / 12s — close reveal (reuse source ref, no edit)

Voice continuity: --reference-audio from Seg 1 mp3 → Seg 2

Estimated cost:
  Seg 1 R2V (12s, 1080p):  480 cr
  Seg 2 R2V (12s, 1080p):  480 cr
  Total Seedance:          960 cr

OK to proceed, or want to adjust duration / resolution / audio / aspect?
```

The last line names the generic settings that the skill says users are most likely to override, even after a full brief. They are raised now because generation costs tokens and time, and a running job's settings are not easily changed. Ordinarily Claude waits for "yes / proceed / go" or a tweak and does not treat silence as agreement.

In Claude Code's auto mode the same text is printed in full, and the bash call that starts generation follows in the same turn. A Seedance segment takes about 1-3 minutes, during which the user reads the plan and can kill the background task if it is wrong.

Order still matters in auto mode. The plan cannot appear after the call has begun, and it cannot be omitted on the grounds that "the brief was clear enough". The script cannot be compressed either. Since the skill regards UGC without a script as a guaranteed regression, Claude drafts one for the plan whenever the user supplied no quoted speech.